**Three-way split: train, validation, test**

The three-way split is an optional layout for hill-climbing a Claude-powered app on a large eval, about 150 cases or more. Train supplies the transcripts that the analyzer reads. Validation is scored every round and picks the winner. Test is held back until the end, so the final number is untouched by round selection. The layout adds bookkeeping that most evals do not justify, and a plain train/test split remains the default.